**Tool or skill placement for reference material**

A tool or skill can hold a large reference document so that it is no longer sent in every Claude API prompt. The move pays off when calls need only a section of the text. Two findings argue against it. One is that each call needs most of the document. The other comes from the eval, the test set that scores quality: misses on cases that hinge on rules the model has to go looking for.